Priya maintains an extensible app and wants her architecture map to show which links activate an add-on and which are plain imports. Two connection types in the code map template handle this; the template belongs to the playground skill of the Playground plugin in Anthropic's claude-plugins-official repository. Plugin or skill activation is marked with `skill-invoke`, an orange (#f97316) line in a long dash with the pattern (8,4). Import and require relationships are marked with `dependency`, a gray (#6b7280) dotted line. In the template's data, the style follows the `type` field of each connection object, which also carries `from` and `to` node ids, so Priya sets `type` to `skill-invoke` or `dependency` on each link.